**Our repo uses AGENTS.md for every coding tool, but Claude Code seems to ignore it since we added a CLAUDE.md. Do we need to maintain two copies?**

No. Keep `AGENTS.md` as the one file every tool shares, and have the `CLAUDE.md` next to it pull that file in with an import line:

```markdown
@AGENTS.md
```

By default, Claude Code reads `AGENTS.md` directly only when no `CLAUDE.md` exists in your working directory or above it, which explains what you are seeing. The import is the fix in three situations: your project also has a `CLAUDE.md`, you have set **Project instructions** (in the `/config` panel) to `claude-md`, or your session can't load `AGENTS.md`, for example on a Claude Code version before v2.1.277.